Some sessions gone, the rest still in place, and an error in hand: this state can follow an attempt to remove a project in claude.ai's new projects experience. The error is either a 429 or a 503 lacking an error code, and whichever sessions were deleted ahead of it remain deleted. This is a partial delete by the Compliance API's Delete project endpoint, which Claude Enterprise organizations call with a Compliance Access Key.